**Keeping page scripting switched off in browser use**

Script execution inside a live webpage is withheld from Claude unless you opt in, and the recommended precaution for the browser use tool is to leave it off until a real need arises. Opting in takes a `configs` setting on the toolset entry:

```json
{
  "type": "browser_toolset_20260801",
  "configs": { "javascript_exec": { "enabled": true } }
}
```

Once enabled, Claude can send JavaScript in a `text` input, your application runs it in the page context, and the last expression's value comes back as text. The member providing this is `javascript_exec`.